**Which errors should my script expect from the plugin marketplace archive validation endpoint?**

Validate Plugin Marketplace Archive (`POST /v1/organizations/plugin_marketplaces/validate_archive`), part of the Plugins API for Claude Enterprise organizations, has two error codes of its own: `unsupported_charset`, sent with HTTP 400, and `sandbox_egress_restricted`, sent with HTTP 403. Like every method in the API, it can also return the general HTTP errors, so your handler needs a fallback branch. Keep these apart from validation failures. An archive that can't be read as a marketplace is not refused with an error. You get a report back with `valid: false`. The Plugins API is not available to Claude Platform (Claude Console) organizations or to organizations with HIPAA readiness enabled.